**Q: `helm upgrade` on the sandbox chart stopped with a conflict over `.spec.replicas`, right after our self-hosted Claude Managed Agents database restore. Should I scale the dispatcher up by hand or roll back?**

Neither. If `.spec.replicas` is the only conflict, run the same `helm upgrade` again with `--force-conflicts`.

Sandboxes must start in a way that applies the temporary workspace retention of `0` (`dispatcher.retentionDays`), which keeps idle sessions from losing `/workspace`. Running `helm upgrade` on each sandbox chart release does that and starts its dispatcher. Don't scale the dispatcher up first, and stay away from `helm rollback`, which can raise the value again.

Docker Compose has a similar trap with `CMA_SANDBOX_WORKSPACE_KEEP`: `docker compose start` keeps the old value, so use `docker compose up --build -d`.